Protocol writers who need to set out who is barred from a trial, which diet and lifestyle limits apply, and how failed screenings are handled can find guidance under "5 Study Population" in the NIH-FDA template for Phase 2 and 3 IND/IDE (Investigational New Drug or Investigational Device Exemption) trials. Those topics sit in 5.2 Exclusion Criteria, 5.3 Lifestyle Considerations and 5.4 Screen Failures. Anthropic's anthropics/healthcare GitHub repository carries this template inside its clinical-trial-protocol skill, at `assets/FDA-Clinical-Protocol-Template.md`.